Claude's Message Batches API accepts many requests in one call, and each of those requests can carry a PDF. It is one of the approaches for scaling PDF processing on Claude Platform to high volume. A team that wants the tables in a large set of financial reports analyzed can place one request per report in a batch and submit them together. The work then runs asynchronously, and the results are retrieved once processing ends. In the Python SDK the entry point is `client.messages.batches.create`.